**When a Claude agent works without reporting progress**

An agent built on Claude Platform may go quiet, moving through tool-calling steps while sending no progress updates. A developer who wants to hear from it can keep a count of those silent steps and then prompt Claude for an update. The means of asking is a turn-scoped system message. Anthropic's examples for thinking, Claude's reasoning feature, cover this count-and-remind approach under the title "Reminding a quiet agent to send progress updates."